**A bug stuffed a huge string into one of our Claude OAuth request parameters. I expected `invalid_request` but couldn't find it in the reply. Why?**

In Claude Platform OAuth (beta), a parameter that's too long doesn't get the usual JSON body with `error` and `error_description`. What you get depends on the endpoint.

The revocation endpoint returns a `400` that carries only the status. Correct the request and don't retry it.

The pushed authorization request (PAR) and token endpoints answer in another format, which might not be JSON. They do the same for an unknown `grant_type`, for rate limiting by `auth.claude.com`, and during an outage. Since the body can't be relied on in those cases, handle any response without a string `error` by its HTTP status.